`text_editor_20250124` is the text editor tool version for models earlier than Claude 4 on the Claude API, and `text_editor_20250728` is the version for Claude 4 and later models. This pairing is model-keyed: the model you target determines the version, not a capability you want. The text editor is a client tool that your application executes, and neither version requires a beta header.